Message threads (beta) on the Claude Messages API cache nothing by themselves, so prompt caching remains the developer's choice. To have each turn cached when using the SDK thread helper, add one optional setting at creation time: the top-level `cache_control`. TypeScript writes it as shown below, and Python writes `cache_control={"type": "ephemeral"}`.

```typescript
import Anthropic from "@anthropic-ai/sdk";

const client = new Anthropic();
const thread = client.beta.messages.thread({
  model: "claude-opus-5-6",
  max_tokens: 16000,
  cache_control: { type: "ephemeral" },
  system: "You are a writing coach.",
});
```